Less than 3 seconds is the time Anthropic gave for one of its models to read a data-dense research paper, charts and graphs included. The figure appeared in Anthropic's customer story about Perplexity, the conversational answer engine, as one of its headline numbers. The model it described was Claude 3 Haiku, which Perplexity ran in the free tier of its search engine.